**Questions and answers on AI-assisted registry abstraction at Carta Healthcare**

*What is a clinical registry for?*
It gathers standardized data about patients with a diagnosis, procedure or condition in common. Hospitals submit data so they can benchmark outcomes, find gaps in care and drive quality improvement, and the registry is only as valuable as what goes into it. Preparing that data from patient records is called abstraction, and the people trained to do it are abstractors.

*Why did Carta Healthcare move away from NLP?*
Its early systems applied natural language processing (NLP) to extract registry data automatically, and pattern recognition turned out to be unable to replicate clinical judgment. Hannah Glaser, Applied AI Applications Manager at Carta Healthcare, gives this as the reason the company moved to large language models (LLMs).

*Why Claude?*
Carta Healthcare evaluated several models first. Glaser says none of the others it evaluated showed the same capability for understanding and interpreting clinical documentation.

*What must such a system understand?*
In Glaser's words, it must know "how to read clinical language in context, weigh conflicting evidence across documents, apply temporal logic relative to specific procedure dates, and handle ambiguity."

*Is the answer always clear-cut for human experts?*
No. Anthropic's April 8, 2026 article on the company notes that three abstractors reviewing the same cardiac case can arrive at different but defensible answers. Physician notes may point one way and imaging studies another, and the right answer requires weighing both.

*What results were reported?*
According to that article, Carta Healthcare's Lighthouse platform processed over 22,000 surgical cases a year across 14 hospitals at one large health system. Inter-rater reliability, the standard industry measure of abstraction accuracy, reached 98-99%.